Workload Identity Federation profiles, `ant auth login` and API keys are the three ways to give Anthropic's beta Terraform provider a Claude API credential, and each has its place. The federation profile, selected with the `ANTHROPIC_PROFILE` environment variable, is for pipelines. The `ant auth login` sign-in is for a person at a terminal. The API key is for cases where neither of the others works. Whichever is chosen, keys and tokens stay out of the `provider "anthropic"` block, because a saved plan would hold them.